**After choosing Uninstall for the Claude Code VS Code extension**

**Uninstall**, available when you select **Claude Code** in VS Code's Extensions view, removes the Claude Code VS Code extension. Two things remain afterward. The extension leaves data behind, and the Claude Code CLI (the `claude` command-line tool) can reinstall the extension. Both can be handled once the uninstall is done: you can remove the leftover data, and you can keep the CLI from installing the extension again.